Code that never sets the effort parameter runs at `high` on one Opus model and at `medium` on another, which matters during an upgrade. The `high` default on the Claude API belongs to Claude Opus 4.6, and the `medium` default belongs to Claude Opus 5.6. On the newer model, adaptive thinking (the model choosing how much to think, steered by effort) is also always on. Both models offer 1M tokens of context and up to 128K output tokens on synchronous Messages API calls.